**The critical-path countdown in Claude Code**

The two-minute countdown can appear on the terminal's permission prompt for a critical-path removal, a dangerous delete such as `rm -rf ~`, when Claude Code runs in `auto` or `bypassPermissions` mode. It applies in v2.1.281 and later. Should the time expire with no answer, Claude Code denies the command and tells Claude what to do instead, which lets an unattended session carry on. Pressing any key while the prompt is showing halts the countdown, and the prompt then waits for your answer.